Before installing anything, paralegal Joanne needs to know which of her department's existing systems an IP assistant can work with, and whether she must have them all. The ip-legal plugin in Anthropic's claude-for-legal repository can work with five kinds of integration:

- IP management systems: Anaqua, CPA Global, PatSnap, Clarivate
- Patent research: Solve Intelligence
- Legal research: CourtListener, Descrybe
- Document storage: Google Drive, SharePoint, Box
- Slack

None of them is required. The plugin's onboarding interview, the cold-start-interview skill, checks which connectors are in place and tells the user: "You don't need all of these. Core features work with file access alone." Joanne's department has only SharePoint and Slack, and she can still begin using the core features.